After an acquisition, a food distributor has three linked Claude Enterprise organizations. Its automation engineer holds one Enterprise Admin API key, created in the head-office organization, and wants to trial a route-planning plugin with a small team. The plugin lives in the warehouse division's organization.

That key cannot make the changes. In the Plugins API, the `write:plugins` scope acts only on the organization in which its key was created. A pilot rollout involves two scopes: `read:rbac_groups` to look up the group with `GET /v1/organizations/rbac_groups`, and `write:plugins` to set and remove installation settings, which control who can use the plugin.

She has two choices. She can create one key in the warehouse organization, which holds the plugin, and give it both scopes. Or she can create a second key in the warehouse organization and use it for the `write:plugins` steps.